`container_upload` is a content block type in the Claude Messages API (`POST /v1/messages`) that represents a file to be uploaded to the container. The block has a `file_id` string and an optional `cache_control`, which may also be null. A file uploaded through this block is available in the container's input directory.

```json
{
  "type": "container_upload",
  "file_id": "FILE_ID"
}
```